To find out which workers an environment has on a self-hosted Claude Managed Agents server, turn to an administrator. People holding the `developer` or `user` role can see every environment in the server's web console, while creating environments is an administrator's job. The place where an administrator views the workers of a given environment is its **Workers** tab.